Leaving a Claude Team or Enterprise organization may cut off access to the artifact links in a member's exported data, because owned artifacts appear there as links. Alongside those links, the member's export holds their own chats. Two things won't be found in it: the contents of uploaded files and, for now, a separate Claude Meetings (beta) folder.